Copyleft obligations, attribution and license compatibility are what an open source license compliance check covers in Anthropic's claude-for-legal IP Counsel Plugin; it is pointed at a repository or a list of files with `/ip-legal:oss-review [repo / file list]`. An agreement raises other questions, namely its assignment, license grant, IP indemnity and OSS (open source) reps. Those contract terms are handled by the plugin's `/ip-legal:ip-clause-review [file]` command.